"Workflow run" is the Claude Managed Agents (beta) name for one execution of one workflow. The workflow itself is a program, written by an agent, that runs many agents and combines what they return. Both depend on the feature called dynamic workflows, which gives an agent the ability to write such programs and to start runs of them. The three terms therefore name different things: the feature, the program, and a single execution of the program.